**Borders and edge-to-edge content in inline MCP Apps**

An MCP App shown inline in a Claude conversation can render inside a bordered card or without a border. The developer controls this with `_meta.ui.prefersBorder`, which takes `true` or `false`. Left unset, the content appears borderless on web and bordered on mobile.

```json
{
  "_meta": {
    "ui": {
      "prefersBorder": false
    }
  }
}
```

The choice affects spacing. Safe area insets are pixel values, read from `hostContext.safeAreaInsets.{top, right, bottom, left}`, that keep content within the visible region. An app applies them as padding on its root container, or as `scroll-padding` on scroll-snap containers so that items settle where they can be seen. A bordered card has built-in padding that absorbs most of these insets. Borderless content runs edge-to-edge with no host padding at all, which makes honoring `safeAreaInsets` essential.

Borderless mode is a good match for carousels and other horizontally scrolling content that should bleed to the screen edges while moving. For such a row, set the left and right insets as `scroll-padding-inline` on the scroll container:

```js
const { left, right } = hostContext.safeAreaInsets;
scroller.style.scrollPaddingInline = `${left}px ${right}px`;
```

With this in place, cards at rest sit clear of the device edges, yet they can still slide underneath those edges during a swipe.